**Q: Does everything in a skill get loaded into Claude's context window at once?**

It doesn't. The skill-creator skill in Anthropic's financial-services repository describes a design principle called progressive disclosure, a three-level loading system for managing context efficiently. The first level is the metadata, the skill's name and description at about 100 words, which is always in context. The second is the body of SKILL.md, the skill's instruction file, which should be under 5k words and loads when the skill triggers. Bundled resources make up the third level and load as needed by Claude. The guide calls that level unlimited because scripts can be executed without being read into the context window.